A fifth-grade teacher swaps a word problem's setting from a bake sale to a soccer tournament. Her fear is a leftover mention of cupcakes buried in a teaching note that she reads aloud in class.

Anthropic's `k12-lesson-plan-creation` skill addresses this with what it calls a consistency sweep, required after any change to context, numbers or a task. Claude first edits `lesson.json`, the baseline file behind all the documents. It is then told to re-read every document and update every sentence that still mentions the old context, names or numbers. The finish line is strict: when the sweep is done, no document may reference the replaced content anywhere. The skill gives its reason, stating that "stale prose is the most common consistency failure." For this teacher, the sweep covers the lesson plan, the student materials and the observation template.